**Runbook: a Claude Tag Bundle request returned `503`**

*Applies to:* the Claude Tag API (beta, Claude Enterprise organizations only, beta header `experimental-claude-tag-2026-10-21`), with the Compliance API on so that the Activity Feed records changes.

After a `503` on a request that changes a Bundle, the Activity Feed and the stored Bundle may disagree. Do not use the feed to decide whether the change went through.

1. **Identify what the request was changing,** because the mismatch takes a different form for each part.
   - *Repositories:* an event can exist with an empty list of repository changes.
   - *Plugins:* there might be no event at all.
   - *Credentials and domain entries:* events can exist although nothing was stored.
2. **Read the stored state.** Fetch the Bundle's repository lists, plugin list, credential list, or domain entries, whichever the request touched.
3. **Compare credential events with the credential list.** The names to look for are `ccr_agent_proxy_credential_created` for an addition, `ccr_agent_proxy_credential_updated` for a change of name, hosts, or `auth`, and `ccr_agent_proxy_credential_deleted` for a deletion. A `ccr_agent_proxy_credential_created` event for a credential that the list lacks fits the failure pattern in step 1. The fourth credential event, `ccr_agent_proxy_credential_rotated`, reports a secret replaced outside the API.
4. **Rule out a colleague's edit.** Changes made in claude.ai record the same events as changes made with the API, apart from a few exceptions such as replacing a secret. A single query of the feed therefore covers both places. An event from the API has an `api_actor` with your Enterprise Admin API key's `apikey_` ID.

The reads in step 2 add nothing to the feed, since `GET` requests are not recorded.